**Q: Can I point my Claude Code plugin's eval directory at a sibling folder with `..`, or at an absolute path?**

Neither is accepted. A custom eval directory for `claude plugin eval` must be a relative path of plain directory names, such as `qa` or `quality/evals`. What happens with a bad value depends on where you set it. As the value of the `--eval-dir` flag, an absolute path or one containing `..` is an error. As the `experimental.evals` value in `plugin.json`, an unusable path prints a `Warning:` line and the run uses the default `evals/` directory instead, so watch the output for that warning. This manifest entry is valid:

```json
"experimental": { "evals": "quality/evals" }
```